Setting up a new API spend limit at the workspace level adds an activity to Anthropic's Compliance API feed (`GET /v1/compliance/activities`). The activity may include `workspace_id`, `tagged_spend_limit_id`, `limit_usd`, `limit_action` and `request_source`, none of which is required. It is recorded as `workspace_spend_limit_created`, a different type from `workspace_member_spend_limit_created`, which covers Claude Code spend limits.